**Q: I administer our Claude apps gateway. Will its log tell me before the certificate it uses with our identity provider expires? And can I get more detail when an upstream connection fails?**

Claude Code 2.1.290, released October 5, 2026, addressed both points in the Claude apps gateway's log.

For certificates, the release made the gateway log a warning during the last 30 days before the certificate it presents to the identity provider expires. That gives you a 30-day window in which the log flags the coming expiry.

For upstream failures, the release improved the warning logged when an upstream's cloud credentials or connection fail, so that it ends with the underlying cause. When you troubleshoot one of these failures, read the end of the warning for the reason.